**Why Claude is refused by AWS in a new Slack conversation**

Creating a Slack channel, starting a group DM, or receiving a direct message from a member without a Claude account each brings a separate Claude Tag agent, with its own token subject. For new channels there are exceptions, such as a public channel shared across workspaces in your Enterprise Grid. If your AWS role only accepts a list of full subjects, the new agent is refused until its subject joins that list. That refusal is the expected behavior of a trust policy that lists exact subjects.